The `agent` parameter of `client.beta.sessions.create` in the Python SDK for Claude Managed Agents (beta) accepts an object with `type`, `id` and `version`. This form pins the session, an agent instance within an environment, to one specific agent version:

```python
pinned_session = client.beta.sessions.create(
    agent={"type": "agent", "id": agent.id, "version": 1},
    environment_id=environment.id,
)
```

The example, which uses a previously created `agent` and `environment`, runs version 1. Pinning gives exact control over which version runs and allows new versions to be rolled out in stages, independently.